The development `docker run` command for the Anthropic Computer Use Demo (anthropics/claude-quickstarts) starts the container after `ANTHROPIC_API_KEY` has been exported. It passes the key with `-e`, mounts `$HOME/.anthropic` at `/home/computeruse/.anthropic`, mounts the local Python module, publishes ports 5900, 8501, 6080 and 8080, and runs the image with `-it`.

```bash
export ANTHROPIC_API_KEY=%your_api_key%
docker run \
    -e ANTHROPIC_API_KEY=$ANTHROPIC_API_KEY \
    -v $(pwd)/computer_use_demo:/home/computeruse/computer_use_demo/ \
    -v $HOME/.anthropic:/home/computeruse/.anthropic \
    -p 5900:5900 \
    -p 8501:8501 \
    -p 6080:6080 \
    -p 8080:8080 \
    -it computer-use-demo:local
```